Beach resorts, airport stays, pet-friendly rooms, extended-stay options, business accommodations and affordable hotels can be compared on price and amenities during a conversation with Claude. The comparisons draw on the Wyndham Hotels & Resorts portfolio, and the plugin that makes them possible is listed in the Claude marketplace as Wyndham Hotels and Resorts.